The README of the plugin-structure skill, part of the plugin-dev toolkit for Claude Code, lists three related skills that it works well with. hook-development is for creating plugin hooks. mcp-integration is for integrating MCP (Model Context Protocol) servers, and marketplace-publishing is for publishing plugins. The README qualifies both mcp-integration and marketplace-publishing with the words "when available".